**Why MCP did not swap SSE for a two-way stream**

Some hosting environments cannot keep a connection open for a long time, which makes SSE streams a problem for Model Context Protocol (MCP) servers on the HTTP transport. A two-way stream would not have fixed that limitation or improved fault tolerance, and it would have added wire-protocol complexity, such as a dependence on HTTP/2 or HTTP/3. For those three reasons, the bidirectional stream approach was rejected in SEP-2322 (Multi Round-Trip Requests, created 2026-02-03, status Final). Protocol changes made after finalization appear only in the current specification and its changelog.